**Q: Someone told me Anthropic has no personal tie to the lab behind Skyline. True?**

That is mistaken. Dario Amodei, co-founder of Anthropic, was previously a member of the MacCoss Lab at the University of Washington. The lab develops Skyline, open source protein analysis software that has been in active development since 2008 and is maintained by principal developer Brendan MacLean. Anthropic notes Amodei's former membership in a footnote to its article on how MacLean onboards Claude Code like a new developer. MacLean is also a Claude Developer Ambassador, and his lab is part of the Claude for Open Source program.